**I spotted something about App Attest in our Claude Compliance API activity feed. What event is that, and how do I match it to a request?**

The activity type is `platform_app_attest_authentication`. It appears in the feed at `GET /v1/compliance/activities` when an attested mobile device attempts to exchange an Apple App Attest assertion for Anthropic API credentials. It records an attempt, so its presence alone doesn't mean that credentials were issued. The optional `status` object holds the outcome.

For matching, read `request_id`, the Anthropic API request identifier provided for correlation. The field is optional and can be null, so it may not be available on a given activity. To list these events on their own:

```
GET /v1/compliance/activities?activity_types[]=platform_app_attest_authentication
```